**Can effort change after the first turn?**

Yes, on supported platforms and in beta. Take a coding session with Claude Sonnet 5.6 that starts with quick lookups at `low` effort and later reaches a harder debugging step where the developer wants `high`. The effort level can be switched at that point, partway through the same conversation. The feature that makes this mid-conversation change is called per-message effort.